**There are test-set transcripts in `traces/`. Isn't that leakage?**

*I thought the point of a train/test split in eval hill-climbing was that test cases stay hidden.*

They stay hidden from the part that matters. In `/claude-api hillclimb`, a full transcript is saved for every case and every rep (repeat run), train and test alike, one file each:

```
traces/<id>_rep<k>.json
```

The separation happens when the files are handed out. The analyzer, which reads transcripts and proposes the next change to your Claude app, is given only the train ones. Test cases are run and recorded but don't feed its proposals. That matters because the result that counts at the end is the test-set change versus the starting point.